**Worked example: a first gateway rollout of the Claude Office add-in**

An admin runs `/claude-for-msft-365-install:setup`, the wizard in Anthropic's `claude-for-msft-365-install` plugin, to route the Claude Office add-in through the company's LLM gateway. Each user has a separate gateway token, so those tokens were written as per-user extension attributes with an `az rest PATCH` for the members of one team.

**Before deployment.** The 1-token probe sent to the gateway returns 200. On the gateway path that is the required proof, and the wizard does not let Claude proceed without it. Claude records the verified model name in the setup log. A Vertex AI admin would have needed a confirmed "Enabled" status instead, and a Bedrock admin a test prompt that still answers 15 minutes after the first.

**Upload.** At `https://admin.cloud.microsoft/?#/Settings/IntegratedApps`, the admin picks **Upload custom apps**, App type **Office Add-in**, then **Upload manifest file (.xml) from device**, and selects `manifest.xml`.

**Users screen.** **Entire organization** suits the case where nothing varies per user, and here it would leave unPATCHed colleagues opening the add-in with no config. The eventual target is **Specific users/groups** covering exactly the PATCHed team. Because this is a first deployment, the admin, who is one of the PATCHed users, starts with **Just me** and continues through **Accept permissions** and **Finish deployment**.

**Afterward.** The admin allows up to 24 hours for propagation, which is usually much faster, and finds the add-in under **Home → Add-ins** in Excel, where it also appears in Word and PowerPoint. With it confirmed working, the admin widens the assignment to the team, and no redeployment is needed.